Showing one body of data as a chart, as a table and as a timeline takes three components and a single UI state in the design of the email-agent demo (anthropics/claude-agent-sdk-demos repository). Each React component reads that shared persistent data and presents it in its own form. The demo's UI State and Components Specification names this property reusability and counts it among its design goals.